"Do I have to write a separate definition for every click, page load and page read?" asks a QA engineer who is sketching an agent that checks his team's marketing site. With Claude's browser toolset, `browser_toolset_20260801`, he does not. As the Browser Toolset Quickstart in the anthropics/claude-quickstarts repository describes it, the developer declares one toolset entry in `tools`.

From that single entry, the model calls each browser action as its own tool: `navigate`, `read_page`, `left_click` and the rest. The model issues the calls, and a driver runs them in a browser. In the quickstart, that driver is a subclass of the SDK's abstract browser toolset that controls one Chromium tab, and the SDK supplies the tool schemas.